**Q: My understanding is that fallbacks are purely a server feature, so when a provider lacks them I'm stuck with nothing in C#. Is that right?**

That view is out of date. On 2026-06-09, version 0.5.0 of Anthropic.Aws, the AWS package of the Anthropic C# SDK, added client-side fallbacks middleware. It was intended for exactly your situation: API providers that do not support server-side fallbacks. Middleware here is code that runs in the client's request path, so the fallback happens in your application's client and doesn't depend on the provider offering it. The release covered the server side as well, adding support for claude-mythos-5 and claude-fable-5 with server-side fallbacks on refusal. To use the middleware, be on Anthropic.Aws 0.5.0 or later.